The support team at a bicycle shop keeps its repair guides in a Python dictionary named `docs`, keyed by ID. Lucía, their developer, wants the client app to know which guides exist so it can suggest names while someone types.

A direct resource in a Model Context Protocol (MCP) server fits, because the list lives at one fixed address with no parameters. Using the MCP Python SDK, she writes:

```python
@mcp.resource(
    "docs://documents",
    mime_type="application/json"
)
def list_docs() -> list[str]:
    return list(docs.keys())
```

Here `docs://documents` is the static URI the client requests, and `application/json` hints that the data is JSON. The function returns an ordinary Python list of the dictionary's keys, and the SDK serializes it automatically.